**Design note: why a Claude debate simulator calls Claude while it runs**

A debate practice artifact (an interactive tool that Claude builds in a conversation) has to answer whatever its user argues. Pre-written responses are fixed before the user says anything. A simulator that uses Claude creates its counterarguments on demand instead, and those arguments adapt to the particular position that the user defends.

The artifact uses Claude's API for three jobs:

- generating counterarguments in real time,
- evaluating the user's responses,
- adapting the difficulty to the user's performance.

The Debate Practice Simulator in the Claude Academy example shows how these jobs appear in a finished tool.

*Opposition.* Before practice starts, its Research Phase has Claude produce a research brief covering the 3 strongest opposing arguments and the evidence for them. Claude also creates an opponent persona that holds the opposing view, and this is the opponent the user faces.

*Evaluation.* In the Practice Interface, Claude analyzes each reply as it arrives, looking at its logic, its evidence and its rhetoric. A visual dashboard tracks three things: strong arguments, weak responses and dodged questions.

*Difficulty.* The opponent's pressure changes with the user's behavior. A dodged question draws harder pressing, and a strong point is acknowledged.

Both evaluation and difficulty depend on text that does not exist until the user types it, which is why the tool needs Claude during practice and not only when the artifact is built.